**Which Claude Opus 5.6 breaking changes apply to your starting model?**

How much Messages API code must change for `claude-opus-5-6` depends on the model it runs on today. This guide sorts four of the changes.

**Starting from Claude Opus 4.5 or Claude Opus 4.1.** Search for requests whose final message is a prefilled assistant turn, meaning the opening of a reply that you wrote yourself. Claude Opus 5.6 returns a 400 error for them. Choose structured outputs (JSON that follows a schema) or system prompt instructions as the replacement. Search also for `output_format`, which is deprecated, and move its value to `output_config.format` (`output_config.format_` in Ruby, `outputConfig.format` in Java and PHP, `OutputConfig.Format` in C# and Go). Left in the request body without the `structured-outputs-2025-11-13` beta header, it draws a 400 error. The next two groups apply to you as well.

**Starting from Claude Opus 5, 4.8, 4.7, 4.6, 4.5 or 4.1, or Claude Sonnet 5.** If the app has computer use, it must adopt the `computer_toolset_20260801` toolset. Earlier versions, `computer_20251124` and `computer_20250124` among them, fail with a 400 error. On the Claude API the message identifies the rejected type after this opening:

```text
'claude-opus-5-6' does not support tool types:
```

**Starting from any of those models, Claude Opus 5.5 or Claude Sonnet 5.5.** If the app uses structured outputs or strict tool use, prepare for a stop reason that your current model never returns, `schema_enforcement_failed`. It can appear in the rare case that a response doesn't match your schema. Install the latest SDK version, discard such responses, and retry a limited number of times. On Amazon Bedrock the same situation surfaces as an error.